**My provisioning script might run twice for the same workspace. If it adds that workspace to a Claude API telemetry destination a second time, will I get a duplicate or an error that I need to catch?**

Neither one. When the workspace is already on the destination's workspace list, the Claude API's Add a Telemetry Destination Workspace endpoint (`POST /v1/organizations/telemetry_destinations/{destination_id}/workspaces/{workspace_id}`) changes nothing and hands back the entry that already exists. Your script can repeat the call without first checking whether the workspace is listed.

Because the response is the existing `TelemetryDestinationWorkspace` entry, its `created_at` field is the time the workspace was originally put on the list. Other rules still apply to a first-time add: an archived workspace that isn't listed yet can't be added, and a list tops out at 1,000 workspaces.